An Admin API key cannot be used to read an organization's federation rules through the Claude API. The credential that works is an OAuth access token, and its scope must be `org:admin`. A script that lists rules therefore has to obtain such a token first and send it as a bearer credential. This requirement applies to List Federation Rules, the endpoint at `GET /v1/organizations/federation_rules`.